**Worked example: identifying a plant with image results in Claude's web search**

Marta has an unfamiliar plant growing by her fence. She opens a chat in Claude with Sonnet 5.5, one of the models that support web search, and makes sure the feature is enabled. She looks for a second switch for pictures and finds none, because image results are part of web search and have no setting of their own.

She describes the leaves and flowers and asks for help identifying the plant by searching for visual matches. Claude selects images from the web search results and shows them directly in the conversation, next to its written answer. Bing powers this image search, and the Microsoft Privacy Statement applies to it. Each image includes a source link, so when one photo looks right, Marta follows it to the original page for more detail.

The same approach works for an insect or an object. It also covers other visual questions she might raise later:

- Before cooking a new recipe, she can ask Claude to show what the dish looks like.
- While considering a purchase, she can ask for photos of the product.
- When two items seem alike, she can ask to see them compared side by side.

Still pictures are one of the non-text formats available. Claude can display interactive content in search results as well.